**Symbols and strings when parsing Claude's JSON in Ruby**

Ruby code that reads a structured output from a raw JSON schema meets both symbols and strings. With the Claude Ruby SDK, the type of a content block is compared with a symbol, while the parsed result is a hash with string keys like `{"name" => "John Smith", ...}`, even when the schema hash in the request used symbol keys.

```ruby
json = response.content.find { it.type == :text }.text
record = JSON.parse(json)

puts record["plan_interest"]
```

The symbol that identifies the block is `:text`, the block is located with `find` on `response.content`, and the string-keyed hash comes from `JSON.parse`.